Planning an upgrade from Claude Sonnet 5.5 to Claude Sonnet 5.6, the maintainer of a property-management inbox assistant on Amazon Bedrock wonders whether cheap retries after a refusal will still be supported.

Those retries use fallback credit, a beta Messages API feature in which the refusal returns a `fallback_credit_token` that cuts the cost of caching the conversation on a second model. Support is listed separately for two Bedrock offerings:

- **Amazon Bedrock:** Claude Fable 5.1, Claude Mythos 5.1, Claude Fable 5, Claude Opus 5.5, Claude Opus 5, and Claude Sonnet 5.5.
- **Amazon Bedrock (bedrock-runtime):** Claude Fable 5.2, Claude Opus 5.6, and Claude Sonnet 5.6.

Claude Sonnet 5.6 is therefore covered on bedrock-runtime, while Claude Sonnet 5.5 is covered on Amazon Bedrock. Both accept the `fallback-credit-2026-07-01` or `fallback-credit-2026-06-01` beta header, and on both the token is bound to your caller identity because there are no workspaces.